# Questions from New Claude Users About Testing and Tools

**What do I need before I can test whether AI can handle my analysis?**
Gather two things from a past round of the same work: the raw data as it looked before anyone analyzed it, and the results you reached without AI. The earlier results matter because you cannot judge whether the AI reaches the right answers unless you already know them.

**What does the test itself involve?**
Claude Academy's Claude 101 course describes it as the delegation diligence loop, a cycle of trying AI on known data and adjusting what you hand over. Start by naming one specific analytical task and being exact about what you need. With your past data in hand, work with the AI to recreate the analysis and assess the output systematically. Finish the round by listing the gaps and refining your delegation, then test once more.

**Is a small, informal test worth the time?**
Comparing Claude's output with your own past work develops your intuition for using Claude on the tasks important to you. It also indicates where to concentrate your checking and prompt refinement.

**How can I work with Claude in the desktop app?**
The Claude desktop app gives you three ways. Chat is for going back and forth with Claude turn by turn, Cowork is for handing work off, and Claude Code is for building software. Claude 101 covers all three in the lesson that follows its material on getting better results.